Only a new version of the file in the hosted store, picked up at the worker's next sync, overwrites a memory file that something in the sandbox has altered. Without that, the worker leaves the file alone, and every subsequent tool call reads the altered text while the worker continues serving the session. This applies in self-hosted Claude Managed Agents (beta) to memory stores attached with `read_only` access.